Finding an interface that did not obviously come from engineers proved difficult when Cyera's Joe Tustin first searched open-source projects for an agentic tool. Code harnesses were plentiful. The trouble, he said, was that concepts like routines and cron jobs appear obvious, yet a person who has never worked with them cannot operate tools built around them. His search ended when he saw Claude Cowork, which he judged a fit for where Cyera's people were.